**One timeout constant isn't enough**

A drone-survey company has Claude stitch aerial photos into maps in the background. The developer uses a single timeout everywhere, although the code pauses in two different situations.

Anthropic's Python tutorial loop for async tools on the Claude Messages API keeps two limits:

```python
MAX_WAIT_SECONDS = 600
MAX_IDLE_SECONDS = 1800

{"type": "wait_20261101", "name": "wait", "max_wait_seconds": MAX_WAIT_SECONDS}
```

`MAX_WAIT_SECONDS` applies when Claude calls the `wait` tool. It caps how long the loop holds that call, meaning leaves it unanswered, and the same 600 is passed in the tool declaration as `max_wait_seconds`. When the hold runs out, the loop answers the call and sends another request.

`MAX_IDLE_SECONDS` applies when Claude ends its turn while a stitching job is still running. The loop waits up to 30 minutes for a job to finish, and it ends if none does. Only models that support async tools can use this setup.